The example driver in Anthropic's Computer Toolset Quickstart puts no bound on the `wait` tool and sleeps for whatever duration the model asks. It also has no recovery when the VNC server stops answering. A screenshot waits 10 seconds and then fails, and so does every later one. The way to reconnect is to build a new driver. The README says a production driver needs most of what the example leaves out, and that the SDK guide to the computer toolset covers each part.